Before resending Claude's reasoning to the Claude API, a request can be checked against a short list. Is every run of thinking blocks complete, unedited and in its original order? Are `user` messages free of thinking blocks? Is `cache_control` absent from all of them? Does something other than a thinking block end the request? A "no" to any of these questions results in a 400 error.